A moving company's quoting system has two Claude parts. Tiny subagents (helper agents with one narrow job) sort items into box sizes, and a main agent assembles the quote over several steps. Running everything at one setting makes the helpers slow and expensive for what they do.

The two lower levels of the effort parameter match these roles. As a general guide, `low` is the most efficient level: significant token savings with some reduction in capability, meant for simpler tasks that need the best speed and lowest cost, such as subagents. `medium` is the balanced level, with moderate token savings, for agentic tasks weighing speed, cost and performance together.

In the Python SDK, helper requests to the Messages API pass `output_config={"effort": "low"}` and the main agent passes `output_config={"effort": "medium"}`. If the recommended levels for the chosen model differ from this guide, follow those instead.